**Three cases where tool results merge into the previous message**

Sometimes a loop on the Claude Messages API has tool results to record while the history still ends with a `user` message of earlier results. With async tools, where slow calls finish in the background, three situations cause this. An error stopped the loop before it stored a response. A response stopped early, for example on `max_tokens`, and was never stored. Or Claude returned no content blocks at all. In each case the new results join the existing message. Only the last case, called an empty response, lets the loop continue: the response is skipped and processing goes on.